Tomasz runs an engineering group of forty and keeps asking in standups, "What's the hardest thing anyone handed to Claude this month?" The answers depend on who happens to speak up.

His company is on a Claude Enterprise plan, so a smart report, which analyzes a sample of a team's Claude transcripts, can answer more evenly. Its section named "Complex, autonomous work" shows the sessions that score highest on four measures: task complexity, time saved, how long Claude worked on its own, and the expertise required.

Smart reports are off by default and must be turned on in the organization's settings. A report covers up to the last 28 days and can include chat, Claude Code and Claude Cowork. If the organization uses zero data retention for Claude Code, the report leaves Claude Code out. It should not be used to evaluate individual performance.